A contributor editing one invoicing workflow finds that a call failed with his first choice of parameters and worked on the retry. He wants to write the fix down and has to decide where.

In Anthropic's small-business plugin, the answer is the shared file `connector-call-shapes.md`. It says that when a call fails on shape and succeeds on retry, the new row belongs in that file and not in a single skill. The reason is reach: every skill that touches the connector gets the fix at once.

The file also has a boundary. It is kept to call shape, such as a parameter name or a required format. If his discovery concerns how a connector behaves, for example a report field showing a misleading total, it goes in that connector's own trap file, such as `quickbooks-report-traps.md` or `gmail-inbox-traps.md`.